A backend engineer named Priya has just added logic to her Model Context Protocol (MCP) server that suggests project names when someone fills in a prompt argument. Before she ships it, she wants to know how the server tells clients that it can offer these suggestions at all.

The answer is a capability declaration. In MCP, suggesting values for prompt and resource template arguments is called completion, and any server that supports completions MUST declare the `completions` capability:

```json
{
  "capabilities": {
    "completions": {}
  }
}
```

The value is an empty object. This is a MUST-level requirement, so Priya has to include the declaration in addition to writing the code that answers `completion/complete` requests, the method clients use to ask for suggestions.